**Q: Running Claude Code inside Emacs `eat`. Synchronized output doesn't seem to get detected. Any override?**

There is one. Claude Code normally relies on auto-detection to turn on synchronized output, and that detection misses some terminals, with Emacs `eat` being a known example. Version 2.1.129 added the environment variable `CLAUDE_CODE_FORCE_SYNC_OUTPUT=1`, which force-enables synchronized output on such terminals.

Set it when launching Claude Code:

```bash
CLAUDE_CODE_FORCE_SYNC_OUTPUT=1 claude
```

The variable isn't specific to Emacs. It applies to any terminal that auto-detection misses, provided you are on 2.1.129 or a later release.